Before pasting a screenshot into Claude Code, consider capturing only the part that matters rather than the whole screen, or shrinking the image first. Those are the fixes when an image you pasted or attached is beyond the API's size or dimension limits. Claude Code signals that problem with `Image was too large. Double press esc to go back and try again with a smaller image.` or `API Error: 400 ... image dimensions exceed max allowed size`.